**What does the Klue plugin for Claude actually do?**

Klue is a connector listed in the Claude marketplace, and it covers three areas: competitive intelligence, win-loss data and deal support. The listing's short description reads "Access competitive intelligence, win-loss, & deal support." According to that listing, connecting Klue to Claude gets you instant, cited answers based on trusted competitive intelligence and win-loss data. The listing names sellers and PMMs as its users, and it offers tools for cards, battlecards, win-loss transcripts and reports, and deals, such as `klue-cards_search` and `deals_get-competitors`.